Imagine revising the agent behind an hourly monitor in Claude Managed Agents (beta) and finding that the next hour's session behaves exactly as before. That is expected, because updating an agent leaves the version used by an existing scheduled deployment (the cron-driven job that creates those sessions) untouched. The deployment run record for a trigger shows an `agent` object with its `version`, as in the example below. To bring the job onto the newest version, update the deployment itself and supply the same agent ID in its `agent` field.

```json
"agent": { "type": "agent", "id": "agent_01ghi789", "version": 3 }
```